The file `build.gradle.kts` in the Claude API Java quickstart consists of five blocks. `plugins` applies `application`, `repositories` points to `mavenCentral()`, and `java` sets the toolchain's language version to 25. `dependencies` adds version 3.27.0 of the Anthropic Java SDK, and the closing `application` block names `QuickStart` as the main class.

```kotlin
plugins {
    application
}

repositories {
    mavenCentral()
}

java {
    toolchain {
        languageVersion = JavaLanguageVersion.of(25)
    }
}

dependencies {
    implementation("com.anthropic:anthropic-java:3.27.0")
}

application {
    mainClass = "QuickStart"
}
```